# The limits on shell commands and Auto mode in Claude Desktop Code sessions

An administrator's control over what Claude Desktop runs depends on a policy file being found, on how its lists are interpreted, and on whether Claude Code's sandbox can start. Version 4.16336.0 (2026-11-03) altered each of these.

On Windows, the policy file `managed-settings.json` belongs in `C:\Program Files\ClaudeCode`, the one folder that Claude Code itself reads. The release removed the fallback that had also read it from `C:\ProgramData\ClaudeCode`.

The remaining changes applied to third-party (3P) deployments. The `autoMode` lists in `managed-settings.json` govern Auto mode in local Code sessions and Cowork tasks, and the entry `"$defaults"` affects how they combine with the built-in behavior. Omitting it has different results by list. An `allow` list without `"$defaults"` replaces the built-in exceptions, while a `soft_deny` or `environment` list without it is added to the built-in rules. Auto mode may therefore ask or block more often than before.

Sandbox coverage moved in the permissive direction in two cases. On Linux hosts where AppArmor stops the sandbox, with Ubuntu 24.04 over SSH as an example, shell commands that had failed began running unsandboxed, outside the reach of `coworkEgressAllowedHosts` and `allowedWorkspaceFolders`. An AppArmor profile for bubblewrap on the host brings the sandbox back.

The second case is a device whose only configuration is a local file, including one that a script copied there. With `coworkEgressAllowedHosts` unset and `blockReadsOutsideWorkingDirectories` off, shell commands in the Code tab can reach the network. Unset and empty differ here: an empty list continues to block network access wherever Claude Code's sandbox runs.